Kenji's queue worker handles one job per message, yet his OpenTelemetry backend scatters each job across several unrelated traces, one for every Claude call.

Calls made outside any parent span each land in a separate trace. To keep all SDK requests and local tool runs of a Claude Managed Agents session together, he wraps the session in one span of his own, as a web handler or queue consumer would. In Python, with `tracer` as his OpenTelemetry tracer and `BETAS` as his list of beta names:

```python
with tracer.start_as_current_span("handle_ticket") as span:
    session = client.beta.sessions.create(
        agent=agent.id,
        environment_id=environment.id,
        title="Queue job",
        betas=BETAS,
    )
    span.set_attribute("anthropic.session.id", session.id)
    # stream events, run tools and send results here
```

Setting `anthropic.session.id` lets a query grouped by session find his span as well. If `agents.create` and `environments.create` run outside the block, each gets its own trace. Claude's tracing is in beta, so names can change between versions.